A graduate student is wiring a new plotting library into her thesis code. The instructions she needs are on a web page, and she would rather hand over the link than copy paragraphs into the terminal one at a time.

Version 0.2.53 of Claude Code, the agentic coding tool from Anthropic that lives in the terminal, introduced a web fetch tool for this. The tool let Claude view URLs that the user pasted in. The student's part was to paste the page's address into her message and ask her question about it, and Claude could then view that page. Searching the web was a separate addition: Claude Code's changelog lists "Claude can now search the web" later, under version 0.2.105.